Samir cuts hair all day in his own shop and has nobody at the counter. Appointments, missed visits, reviews and posts all wait until closing time, and he wishes one helper covered the whole spread. Beauty Salon CRM by MakeBox, a Claude plugin, includes `salon-front-desk`, described as a front desk manager for a hair, nail, lash or barber salon. It handles bookings and free times, missed visits, clients who are due, reviews, offers and posts, and the first days with a new salon. That range matches the pile Samir leaves for the evening. One requirement comes first: the plugin is not a CRM (client and appointment system) by itself, so he needs MakeBox CRM or his own GoHighLevel connected through MakeBox.